# Design note: why the session that runs the loop never reads transcripts

A hill-climbing loop improves a Claude-powered app by cycling through analyze, apply, run and record against a fixed eval. The eval is divided into train cases and held-out test cases. The test score means something only if no test content influenced the changes, and the loop's structure is built to ensure that.

**Fixed rules.** Transcripts are read from the train split and nowhere else. The eval set and the budget stay as agreed unless the app's owner approves a change.

**Two roles.** The outer session coordinates the rounds and chooses changes while seeing nothing but scores. Transcript reading belongs to an analyzer subagent, launched with the Claude Code Task tool. Because the proposer of changes is exposed to train data alone, held-out material cannot leak into a proposal.

**A new analyzer per round.** Each round that needs analysis gets a fresh subagent, which keeps transcript text from accumulating in the outer session's context.

**An explicit file list.** The runner produces traces for all cases, so access to the `traces/` folder would expose test transcripts. The analyzer is given exact `vN/traces/<id>_rep<k>.json` paths from the previous round, limited to IDs in `_state.json.train_ids`, or copies of them in a scratch directory. It is also instructed to open nothing else under `traces/`.

**Filtered score files.** The same restriction shapes the other inputs. From `results.jsonl` the analyzer gets train rows, which hold each metric's per-case score. From `trajectory/scores.tsv` it gets train rows, which show how each case moved over all earlier rounds. The remaining inputs are the current version of the artifact being edited, the scope and off-limits list, and the metric the round targets. Round 1 targets the initial goal and also names the guardrail metrics that must hold.